**Turning off auto mode for a Team or Enterprise organization**

An organization on a Team or Enterprise plan doesn't need to enable anything for Claude Code's auto mode, the permission mode in which a classifier model reviews actions instead of the user. It is available by default. An administrator who wants it off across the organization makes the change in managed settings, assigning the string `"disable"` to the key `permissions.disableAutoMode`.